# Memo to the developers of an MCP server going behind our tunnel

**From:** Platform team
**About:** `docs-mcp` and the Claude Enterprise MCP tunnel

Claude will reach your server through the tunnel's proxy. We gave it a route whose internal URL uses `docs-mcp.example.corp:8080`. Your responses travel back exactly as you send them, because the proxy doesn't modify them. If our log shows `request completed` with 421 or a redirect status, the correction belongs in your settings or in the connector URL. We have three requests.

**Allow the internal host.** Requests arrive with `docs-mcp.example.corp:8080` in the `Host` header. If your server refuses that value, it answers 421. Please add both the host and the port to your allowed hosts.

**Tell us your exact path.** If your server redirects with 301, 302, 307, or 308, send us the path where the redirect ends, and say whether it has a trailing slash. We'll put that final path in the connector URL, slash included.

**Configure your public hostname.** Some servers assemble their public URL from `Host` or from forwarding headers. Through the tunnel, `Host` holds the internal address, and `Forwarded`, `X-Forwarded-*`, and `X-Real-IP` are removed before the request reaches you. `Cookie` and similar request headers are removed as well, and the proxy contributes no forwarding headers. If your server works this way, set the tunnel hostname in its configuration.

If you test against a research preview tunnel in claude.ai, this guidance applies only when it runs release 3.0.0 or later.